Amazon Bedrock accepts the beta `computer_20251124` computer use tool on five more Claude models: Claude Fable 5.2, Claude Mythos 5.2, Claude Opus 5.5, Claude Sonnet 5.5, and Claude Haiku 5.5. The `computer-use-2025-11-24` beta header is still required. With Bedrock's InvokeModel API (`bedrock-runtime`), that value is sent in the request body's `anthropic_beta` array instead of in a header:

```json
{
  "anthropic_beta": ["computer-use-2025-11-24"]
}
```